# Decision guide: scheduling and credentials in Claude Managed Agents

Two Claude Managed Agents features announced in public beta bear on common design choices: scheduled deployments, which run an agent on a schedule, and environment variables in vaults, which store credentials such as API keys.

**If the agent must reach an external system,** there are three connection routes: direct API calls, CLIs and MCP. When a command-line tool for the system already exists, the agent can drive it directly through a shell. Anthropic calls CLIs a fast, lightweight integration path.

**If the agent should not see the API key,** store the key as an environment variable in a vault. The agent's sandbox receives only a placeholder. The real key is added at the network boundary, and only to requests bound for domains you have allowed, so it goes only where you approved.

**If the agent needs access to a customer's code,** Milana offers a precedent. It uses vault environment variables to connect its AI product engineer securely to a customer's codebase, where the agent finds and fixes bugs automatically and large-scale data analysis runs faster than before. Milana says the feature let its agent "invoke private APIs through a CLI without exposing credentials."

**If you maintain your own scheduler,** consider the case of Actively AI. Its cross-account agentic search system for sales teams runs on Claude Managed Agents, and its customers want answers refreshed regularly. The team replaced the scheduling infrastructure it had built with scheduled deployments, and reports that this greatly simplified its stack and improved its product cycles.